`retired_keys`, `retired_buckets` and `expires_at`, fields of the Claude API's beta data controls API, are spelled differently in some SDK languages. Java and PHP use `retiredKeys`, `retiredBuckets` and `expiresAt`. C# and Go use `RetiredKeys`, `RetiredBuckets` and `ExpiresAt`. The fields report the old keys and buckets of Enterprise Frontier Safeguards (EFS), in beta on Google Cloud's Agent Platform, and the time until which each must be kept.